**Choosing among MCP tools, resources and prompts**

Tools, resources and prompts, the three core primitives of a Model Context Protocol (MCP) server, each serve a different part of the application stack. Tools serve the model by extending Claude's capabilities. Resources serve the app by getting data into its user interface. Prompts serve users by offering predefined workflows. To pick one, think about who needs to control the piece of functionality. These are high-level guidelines to apply to your specific use case.